**I've got a coding agent setting up self-hosted Claude Managed Agents, and it has no interactive terminal. How can it chat with a session?**

Have it skip `ant beta:sessions connect`. That `ant` CLI command chats with a Claude Managed Agents session, but it needs an interactive terminal. Without one, split the exchange into two commands. Send the message with `ant beta:sessions:events send`, then read the agent's reply with `ant beta:sessions:events list`.

Both commands must reach your own server, so `ANTHROPIC_BASE_URL` and `ANTHROPIC_API_KEY` need to be set. If the agent's shell drops variables between commands, it has to set them again each time; otherwise `ant` calls the hosted service.